**"Different" compared with what?**

*Anthropic's per-model prompting guides describe what's different. Is each model just compared with the previous one of the same name?*

Usually, with exceptions. These Claude guides name a specific baseline model:

| Model | Compared with |
| --- | --- |
| Claude Fable 5.1 | Claude Fable 5 |
| Claude Fable 5 | Claude Opus 4.8 |
| Claude Sonnet 5.5 | Claude Sonnet 5 |
| Claude Sonnet 5 | Claude Sonnet 4.6 |
| Claude Opus 5.6 | Claude Opus 5.5 |
| Claude Opus 5.5 | Claude Opus 5 |
| Claude Haiku 5.5 | Claude Haiku 4.5 |

Claude Fable 5 crosses families, since its baseline is an Opus model. Two guides use a broader comparison: Claude Fable 5.2 is set against earlier models, and Claude Opus 5 against prior Opus models.